Updating or moving a page through Notion's official remote Model Context Protocol (MCP) server uses a page id: `notion-update-page` and `notion-move-pages` take the id that `notion-create-pages` returns. Working on an issue through Linear's official remote server is similar, since `get_issue`, `update_issue` and `create_comment` take the issue id that `create_issue` hands back. This create-then-operate design for durable resources is the pattern SEP-2567 (created 2026-03-11) recommends as explicit state handles, and the proposal names both servers as existing examples.